**"Can view" versus "Can edit" in a shared Claude project**

*I assumed "Can view" means read-only, so my colleague couldn't ask Claude anything in the project. Do I have to give her edit rights just so she can chat?*

No, "Can view" already includes chatting. When you share a classic Claude project on a Team or Enterprise plan, each member gets one of two permission levels:

- **Can view:** the member sees the project's contents, knowledge and instructions and can chat within the project, but cannot edit it.
- **Can edit:** the member can modify project instructions and knowledge, update member settings, add project tags on Enterprise plans, and actively contribute to the project.

For a colleague who only needs to ask questions, "Can view" is enough.